Ingrid's team operates a collector that developers' laptops can already reach, and she would like usage data to travel there without passing through the Claude apps gateway on the way.

For sessions signed in through `/login`, the gateway supports direct export. In the `env` block of a managed policy, the gateway's per-group settings, she sets `OTEL_EXPORTER_OTLP_ENDPOINT` to the collector's `https://` base URL, for example `https://otel-collector.example.com:4318`. She leaves off the signal path, because Claude Code adds `/v1/metrics`, `/v1/logs`, or `/v1/traces` itself and sends each signal over OTLP/HTTP.

The version that matters here is the one on each developer's machine: Claude Code v2.1.265 or later. Older clients continue to export through the gateway's relay. Claude Code also checks the endpoint first, and a signal that fails a check stays on the relay.